`anthropic.NewClient()` opens Anthropic's sample manual tool loop for Claude in Go, which depends on `github.com/anthropics/anthropic-sdk-go/v2` and the standard library alone. The client, the tools and the first user message are built once, before `for`. Every pass then calls `client.Messages.New` with the same four fields.

```go
client := anthropic.NewClient()
tools := []anthropic.ToolUnionParam{{OfTool: &addTool}}
messages := []anthropic.MessageParam{
    anthropic.NewUserMessage(anthropic.NewTextBlock("What is 2 + 3?")),
}
for {
    resp, err := client.Messages.New(context.Background(), anthropic.MessageNewParams{
        Model:     "claude-opus-5-6",
        MaxTokens: 16000,
        Messages:  messages,
        Tools:     tools,
    })
    // ...
}
```